A procurement coordinator works without Microsoft 365 connected and without stored memory, and she wonders what changes when she runs a sourcing event. The supplier-quote-request skill of the Claude for Manufacturing plugin, in anthropics/claude-plugins-official, spells out each case. Without the M365 document library, Claude asks for the drawing and specification as uploads, and everything downstream is unchanged. Without M365 mail, email drafts are handed back as always, since nothing is sent either way; she pastes or uploads the bids, and Claude does not look for replies. Without memory, the response tracker is printed on each run and is not stored. Claude says so and asks her to paste the tracker back next time.